A language school's IT lead wrote a "panic script" for the agents that draft lesson plans. It removes the school's service account from its Google Cloud role, on the theory that an agent without permissions must halt. In a dry run, the role disappears and the lesson plans keep arriving.

The school uses Claude Managed Agents through Claude Models on Google Cloud (Anthropic managed), the Claude API run by Anthropic and reached through a Google Cloud project. There, access is checked when a session or a deployment is created. The check isn't repeated while the work runs, so revoking permissions leaves running sessions and scheduled deployments (beta) going.

The script should act on the work itself. For a running session, it sends a `user.interrupt` event with no `user.message` event afterward, then waits for the status `idle`. For a scheduled deployment, it pauses, updates or archives the deployment.